**My plan: create Managed Agents sessions uncapped, then attach a budget only to the ones that look expensive. Workable?**

That plan won't work. Claude Managed Agents (beta) accepts a `budget`, the cap on a session's list cost, only in the request that creates the session. A session created without one can't be given one afterward.

The opposite direction is open: if a session started with a budget, you can change that budget later or remove it. So turn the plan around. Attach a budget at creation to every session that you might want to limit, then adjust or remove it once you see how the work is going. The `amount` you set is a string in US cents, so `"500"` is $5.